A pest control advice app sends a team alert labelled "rescued" whenever a backup model appears in a response. Some of those rescued users turn out to have received no advice at all.

The app uses server-side fallback, the beta Messages API feature (beta `server-side-fallback-2026-07-01`) that reruns a refused request on another model. The alert checks only half of what it needs. A `fallback_message` entry in `usage.iterations` shows that a fallback model ran. That model can decline too, so a second check is required: it answered only when `stop_reason` is something other than `refusal`.

This excerpt, where `FALLBACK_MODEL_ID` stands for the fallback model's ID, passes both checks:

```json
"stop_reason": "end_turn",
"usage": {
  "iterations": [
    { "type": "message", "model": "claude-opus-5-5" },
    { "type": "fallback_message", "model": "FALLBACK_MODEL_ID" }
  ]
}
```

The same entries with `stop_reason` set to `refusal` mean that the user got a refusal.